**Anything for charities?**

*I do operations at a small nonprofit, and we use Blackbaud. I assumed Claude's industry-specific integrations were only for banks and pharma companies. Am I wrong?*

Happily, yes. Claude for Nonprofits is one of Claude's industry solutions, alongside those for financial services, life sciences and education. It offers connectors for three services: Benevity, Blackbaud and Candid. A connector is an integration that links Claude to an external tool or data source, so the Blackbaud connector is the one that matches your setup. Claude for Nonprofits also includes getting-started material, which is the place to begin if your organization is new to Claude.